Sixteen tools handle the work of running Zoom whiteboards from a Claude conversation: making new boards, finding, updating and deleting existing ones, managing who collaborates on a board, and getting, saving or deleting its content. Examples from each area are `create_a_whiteboard`, `list_whiteboards`, `add_collaborators_for_a_whiteboard` and `whiteboard_content_get`. All 16 appear in the Claude marketplace listing of the plugin Zoom Whiteboard for Claude.